# Triage sheet: new 400 errors after switching to `claude-fable-5-2`

Most Messages API code written for Claude Fable 5.1 runs on Claude Fable 5.2 as it is. The two share an API surface, always-on adaptive thinking, the restriction on forced tool choice, and the data retention requirement. Four changes can break code, and three of them show up as 400 errors.

**The message mentions a `signature`.**

```text
messages.5.content.0: Invalid `signature` in `thinking` block. The block is bound to a different conversation.
```

The prefix check, which catches edits to earlier turns, has failed. Resending the identical body won't help. The error text offers two ways out: remove the block, or set `thinking.block_binding.prefix_mismatch_behavior` to `"drop_block"`, which requires `thinking-binding-controls-2026-08-01` in the `anthropic-beta` header.

**The request lists `computer_20251124` in `tools`.**
Claude Fable 5.2 rejects this earlier computer use tool on every platform but Amazon Bedrock. Remove the beta header, declare the toolset with no `name` or display dimensions, and adapt the agent loop:

```json
{"type": "computer_toolset_20260801"}
```

**The request uses the advisor tool and returns `invalid_request_error`.**
The advisor tool is in beta and requires an advisor at least as capable as the executor, which is the model running the request. An executor on Claude Fable 5.2 or Claude Mythos 5.2 therefore accepts just two advisors: `claude-fable-5-2` and `claude-mythos-5-2`. Claude Fable 5.1 and Claude Mythos 5.1 are refused like any other model. An advisor on a Claude Managed Agents agent follows the same rule, so update its `model` whenever you change the agent's model.

**No error at all.**
The fourth change returns no 400. Claude Fable 5.1 can't read thinking blocks from Claude Fable 5.2, so they are dropped when a conversation moves back to it.